Thousands of property listings pass each day through a real-estate site's tagging service, which calls Claude through Amazon Bedrock (bedrock-runtime). The task is simple, and the developer wants quicker, cheaper answers without switching models.

Effort, the parameter that controls how many tokens Claude spends on a response, handles this. The `low` level suits simple or speed-sensitive tasks, so the developer sets `output_config.effort` to `low` on the Messages API request.

Amazon Bedrock (bedrock-runtime) lists effort for the Messages API only. The covered models are Claude Fable 5.2, Claude Mythos 5.2, Claude Fable 5.1, Claude Mythos 5.1, Claude Fable 5, Claude Opus 5.6, Claude Opus 5.5, Claude Opus 5, Claude Opus 4.8, Claude Opus 4.7, Claude Opus 4.6, Claude Opus 4.5, Claude Sonnet 5.6, Claude Sonnet 5.5, Claude Sonnet 5, Claude Sonnet 4.6 and Claude Haiku 5.5. Claude Mythos 5 is absent from this list.